**Q: Under Enterprise Frontier Safeguards, where does KPMG expect its data to sit, and what does that change in practice?**

In cloud infrastructure that KPMG controls. Enterprise Frontier Safeguards is Anthropic's misuse-detection offering for enterprises, in public beta as of November 2026. Todd Lohr, KPMG US Vice Chair and Head of Client Technology & Innovation, told Anthropic in an interview dated November 23, 2026 that one of the key tenets of the safeguards architecture will be KPMG's ability to retain data in that infrastructure. He spoke in the future tense about the effect. Where KPMG has regulated or highly sensitive data, he expected the built-in safeguards to let the firm confidently accelerate AI deployment across its highly regulated and sensitive client engagements.